The `examples/settings` folder of the anthropics/claude-code GitHub repository holds example settings files for Claude Code, Anthropic's agentic coding tool for the terminal. The files are primarily intended for organization-wide deployments and are meant as starting points that an organization adjusts to fit its needs. The folder's README carries a warning: the examples are community-maintained snippets that may be unsupported or incorrect, and users are responsible for the correctness of their own settings configuration.